**Can I send Claude Code's sandbox traffic through our own proxy so we can log requests?**

Yes. The Claude Code setting `sandbox.network.httpProxyPort` points the sandbox at an HTTP proxy you run, in place of the proxy Claude Code normally starts. Logging requests is one of the reasons organizations set it, along with inspecting HTTPS traffic and enforcing their own filtering rules.

Plan for one consequence before you switch. Filtering becomes your proxy's job. For any traffic sent to that port, Claude Code no longer applies its domain lists, and it no longer shows network prompts. Whatever hosts you want sandboxed commands kept away from have to be blocked by rules in your own proxy.